After a round trip in which tools are fetched and written back, a custom tool may show `always_allow` instead of the policy it had before. Claude Managed Agents (beta) resets the policy this way whenever an agent or session update includes the custom tool but lacks its policy field. Inspecting the request before it is sent catches the omission. The field to look for is `permission_policy`, called `permissionPolicy` in the Java and PHP SDKs and `PermissionPolicy` in the C# and Go SDKs.